# Pre-launch checklist for a Compliance API collector

Go through these items before scheduling a job that reads chats, sessions and settings from Anthropic's Compliance API.

**Paging and retries**

- [ ] On a rate-limit 429, the job sleeps for the number of seconds in `retry-after` and resends the request.
- [ ] A fallback exists for a missing `retry-after` header, for example when an intermediary removes it: exponential backoff beginning at 1 second and doubling up to 60 seconds.
- [ ] The pagination cursor is saved only after a page succeeds. A 429 returns no data, so the last good cursor remains valid.

**Limits beyond the shared 600 requests per minute**

- [ ] Calls to the remote session endpoints (sessions that run in the cloud) expect a second request budget for the parent organization.
- [ ] Any remote session list call with `order_by=updated_at` is paced for the lower limit on that order.
- [ ] Security posture calls are paced for that endpoint's own lower limit.
- [ ] The 429 handler covers all of these calls, since running out of any one limit produces a 429.

**Chats by project**

- [ ] The query has the form `GET /v1/compliance/apps/chats?user_ids[]={user_id}&project_ids[]={project_id}`.
- [ ] User IDs are gathered first from List organization users, because `project_ids[]` requires one or more `user_ids[]` values.

**Organization settings**

- [ ] `GET /v1/compliance/organizations/{organization_id}/settings` has been tried with an ID taken from List organizations. A 404 for that known-good ID means the endpoint is not enabled for your parent organization, and you should contact your Anthropic representative.
- [ ] The job does not record a settings 404 as "organization missing". The same `not_found_error` body is returned for an organization outside the key's coverage, for an invalid UUID, and for an endpoint that is not enabled, so that existence is not revealed.